**Wildcard resource in the workspace-limited statement**

*`"Resource": "*"` caught my eye in the AWS KMS statement that limits our Anthropic CMEK key to certain workspaces. What's allowed here, and what narrows it?*

The `AllowAnthropicCMEKCrypto` statement for a customer-managed encryption key (CMEK) has `"Effect": "Allow"` and grants two actions, `kms:Encrypt` and `kms:Decrypt`, on `"Resource": "*"`. The organization ID and compartment ID conditions restrict that grant:

```json
{
  "Sid": "AllowAnthropicCMEKCrypto",
  "Effect": "Allow",
  "Principal": {
    "AWS": "arn:aws:iam::915198916910:role/anthropic-cmek-client-us"
  },
  "Action": ["kms:Encrypt", "kms:Decrypt"],
  "Resource": "*",
  "Condition": {
    "StringEquals": {
      "kms:EncryptionContext:anthropic:org_uuid": ["<ORGANIZATION_UUID>"]
    },
    "StringEqualsIfExists": {
      "kms:EncryptionContext:anthropic:compartment_uuid": ["<COMPARTMENT_UUID>"]
    }
  }
}
```

Fill in your Anthropic organization ID and the compartment ID of each workspace that uses the key; unlisted workspaces can't use it. When the key already protects data, the policy needs one more statement.